**Crash reading `stop_details.type` on idle events**

*My Python handler for Managed Agents blows up on ordinary turns because `stop_details` is `None`. Is the payload broken?*

The payload is fine. On the `session.status_idle` event, `stop_details` is `null` for every turn that wasn't refused, so it has a value only when a safety classifier stopped the turn. Guard the read (here the event is a parsed dict):

```python
details = event["stop_details"]
details_type = details["type"] if details is not None else None
refused = "refusal" in (details_type, event["stop_reason"]["type"])
```

The reverse doesn't hold: some refused turns have `null` there too, which is why the last line also tests `stop_reason.type`. Refusals in Managed Agents are in beta on the Claude API and Claude Platform on AWS.